**Q: We have a library of recorded video, some uploaded by our users and some sports clips. Can the Bitmovin plugin for Claude walk me through encoding it, and what are my choices?**

The skill for this job is `bitmovin-encoding-vod`, which guides a user through creating and starting a Bitmovin VOD (video on demand) encoding. It offers five routes: H.264 per-title, H.264 fixed ladder, AV1 per-title for UGC (user-generated content), H.264 hardware-accelerated sports clips, or a custom-built template. Two of them match your library by name. AV1 per-title is the option listed for UGC, and the hardware-accelerated H.264 option is listed for sports clips. Live streams belong to a different skill in the Bitmovin plugin, `bitmovin-encoding-live`.